**The `Link` header in Sentry list responses**

The `Link` header is returned by every list endpoint of the Sentry REST API and drives its cursor pagination. It carries a `rel="next"` URL for fetching the following results. The API reference of the sentry-api skill in Anthropic's claude-tag-plugins repository says not to hand-construct cursors and to follow that URL verbatim; the skill's `SKILL.md` covers the mechanics under Pagination.